Halima runs infrastructure for a small podcast-hosting company on AWS. She asked for access to a Claude model in the one region her GitHub workflow names, and she wants to know whether that single request is enough before she turns on automated pull request help.

It may not be. The cloud providers documentation for Claude Code Action (`anthropics/claude-code-action`, the GitHub action that runs Claude Code on PRs and issues) notes that AWS Bedrock automatically uses cross-region inference profiles for certain models. An inference profile of this kind uses several regions. For those models, the documentation says: "you need to request and be granted access to the Claude models in all regions that the inference profile uses".

If Halima's chosen model is one of these, she requests access in every region its profile uses and waits until each request is granted. The condition applies to certain models only.